**`mcp_server_url` mismatches and their consequence**

`mcp_server_url` must agree with the MCP (Model Context Protocol) server's URL in path, subdomain and any non-default port, or the Claude Managed Agents vault credential is not used. Against a server declared at `https://mcp.linear.app/mcp`, a credential misses if it points at another path on that host, uses a subdomain other than `mcp`, or adds a non-default port. A miss does not cancel the connection: when no credential matches, Managed Agents attempts it anyway, without authentication. Host casing, an explicit default port and a trailing slash do not cause a miss.